Halfway through Friday's stock count, a grocery chain's buyers have long Slack threads going with Claude about supplier orders. A platform engineer is about to restrict one supplier's host and assumes that only Monday's fresh conversations will notice.

The threads already open will notice too. The restriction is a Claude Tag domain entry, a rule in a Bundle that allows or blocks Claude's network requests to named hosts. Changes to domain entries reach both existing and new Slack threads within about a minute. A buyer whose thread depends on that host could see Claude's requests refused in the middle of a task.

The engineer should schedule the change for after the count or warn the buyers first, and allow about a minute before testing the result. The Claude Tag API that makes the change is in beta and open to Claude Enterprise organizations only.